**Resolution thresholds for Zoom Web SDKs**

The HD Video Resolution guide, part of the partner-built Zoom plugin in Anthropic's knowledge-work-plugins repository, pairs each target resolution in Zoom Web SDKs with a minimum container size and a bandwidth requirement. For 360p, the container must be at least 480 × 270 and the bandwidth 600 kbps. For 720p, the minimum is 1280 × 720 (or 720 × 411 in gallery view) with 1.2-1.5 Mbps. For 1080p, the minimum is 1920 × 1080 with 2.5-3.0 Mbps.